Priya leads a small design team. A Slack thread about a homepage refresh has drifted into a debate about the icon set, and Claude has been answering questions in it all morning. She has been copying chunks of the discussion into a new message by hand to restart it cleanly.

Claude Tag, which is Claude working inside Slack, has a command for this. `!fork` carries a thread's conversation on in a new Slack thread. Priya replies inside the existing thread:

```text
@Claude !fork list the open questions about the icon set
```

Two conditions decide whether it works. She has to send it from within a thread that Claude is already part of, and that thread has to sit in a public channel. Her thread meets both, so Claude opens the new thread and picks up the icon discussion there.